**Querying Postgres without writes from a Python Agent SDK script**

A Python script can have a Claude Agent SDK agent answer questions from Postgres while the data stays unchanged. It starts DBHub, an MCP (Model Context Protocol) server, with a `dbhub.toml` containing `readonly = true`, which makes the `execute_sql` tool refuse writes. The server definition and tool permission both go into `ClaudeAgentOptions`:

```python
import asyncio
from claude_agent_sdk import query, ClaudeAgentOptions, ResultMessage


async def main():
    options = ClaudeAgentOptions(
        mcp_servers={
            "postgres": {
                "command": "npx",
                "args": ["-y", "@bytebase/dbhub", "--config", "dbhub.toml"],
            }
        },
        allowed_tools=["mcp__postgres__execute_sql"],
    )
    async for message in query(
        prompt="How many users signed up last week? Break it down by day.",
        options=options,
    ):
        if isinstance(message, ResultMessage) and message.subtype == "success":
            print(message.result)


asyncio.run(main())
```